Request and response headers, search results, citations, vision and mid-conversation system messages have one thing in common for C# developers on the Claude API: each is non-beta. Adopting any of them does not call for `client.Beta.Messages.*` or the types in `Anthropic.Models.Beta.Messages`. Both namespaces define a `MessageCreateParams`, and the right pick for these features is the non-beta version, passed to `client.Messages.*`.

```csharp
using Anthropic.Models.Messages; // non-beta types, used with client.Messages.*
```